**After auditing a big Claude eval case by case with a model, how do I get from a pile of verdicts to "here's what to fix"?**

Start with structured output. Have the per-case auditor, a separate model call for each eval case, return JSON in this shape:

```
{"case_id": "...", "flags": {"ambiguous": {"flagged": bool, "reason": "..."}, ...}, "overall": "ok" | "review" | "broken"}
```

`case_id` identifies the case. `flags` holds an entry per issue type, such as `ambiguous`, each with a `flagged` boolean and a `reason`. `overall` is the verdict for the whole case and takes one of three values: `"ok"`, `"review"` or `"broken"`.

Then cluster the results by flag type. The clusters surface the eval's top issues, and you report each one with example case IDs so that a person can open those cases and see the problem.